The memory tool works on both Google Cloud offerings of Claude: Claude Models on Google Cloud (Anthropic managed) and Claude Models on Google Cloud (Google managed). On either one, it is available through the Messages API with all models, and its status is stable. The tool gives Claude a directory of memory files for storing information and retrieving it in later conversations.